Marta maintains a Windows desktop app for a tutoring company, and her backlog has a dozen meeting features on it. She dreads learning a new API style for each one.

The zoom-meeting-sdk-windows skill, part of the partner-built Zoom plugin in Anthropic's knowledge-work-plugins GitHub repository, says she needs to learn only one. It teaches a universal 3-step pattern for the Zoom Windows Meeting SDK, a native C++ SDK for embedding Zoom meetings. First, get the controller, which follows the singleton pattern. Second, implement an event listener, which follows the observer pattern. Third, register the listener and use the controller.

According to the skill, the SDK has "a perfectly consistent architecture" and "Every feature works the same way." That consistency is why the skill says a developer who knows the pattern can implement any of the 35+ features just by reading the SDK headers.